**Q: Bedrock streaming, Python. Which key in the event holds the words Claude wrote?**

In an event from Amazon Bedrock's `converse_stream`, the generated text chunk is at `event["contentBlockDelta"]["delta"]["text"]`. Check the event type before reading that path, because the stream also yields other events, such as `messageStart` and `metadata`, and the text you want to display is in the `contentBlockDelta` events. The filter is `if "contentBlockDelta" in event:`. Put together:

```python
response = client.converse_stream(messages=messages, modelId=model_id)

for event in response["stream"]:
    if "contentBlockDelta" in event:
        chunk = event["contentBlockDelta"]["delta"]["text"]
```

Each `chunk` is a small piece of the reply, such as "The", and not the whole message.